Mei writes a Claude Code plugin that vets the model's shell commands by passing each one as an argument to her own checking script. She fears her company's safeguards will mistake that for running the command early.

The sec-default mod in Claude Code allows for this kind of gate. When it matches a process against the model calls it remembers, what follows a script's file in argv counts as that script's data, so a gate that reads the command passes. Two things are excluded from being a script's file. A path that starts `/dev/`, or ends in `stdin` or `fd/<number>`, is not one, judged with dots and doubled slashes taken out. Neither is what follows an interpreter named by an argv item that holds a line break. Mei's script, kept in an ordinary file, can take the command as data.